`Model.ClaudeOpus5_6` is the Anthropic C# SDK constant that the Claude API quickstart uses to select the model for a request. Its counterpart in the Anthropic Go SDK is `anthropic.ModelClaudeOpus5_6`. The Python and TypeScript programs skip constants and give the model as the string `"claude-opus-5-6"`. Each line below is one field taken from a request:

```csharp
Model = Model.ClaudeOpus5_6,
```

```go
Model: anthropic.ModelClaudeOpus5_6,
```

```python
model="claude-opus-5-6",
```

```typescript
model: "claude-opus-5-6",
```